The contact-actions skill in the Common Room plugin (Anthropic's knowledge-work-plugins repository) states: "Never run without the seller's approval." A run is one action on an audience, such as enrolling contacts in a sequence, adding them to a call list or exporting them to the CRM. A single approval covers the audience (or the count and filter), the action, the destination, the sender and any edited messages. It also says what can't be undone for that destination.